Two sets of terms cover the software beneath a Linked billing app: your agreement with Anthropic (the Commercial Terms of Service are one example) and the Service Specific Terms. They apply to a prerelease offering that may not suit production use and whose behavior, parameters and endpoints can change while the beta lasts. The offering in question is Claude Platform OAuth, and its classification is Beta Service.